Six regional ski resorts share one corporate owner, and their developer gave each resort's nightly Claude reporting job its own throttle of 600 calls a minute. On nights when the jobs overlap, requests come back as 429 Too Many Requests, though no single job passes its throttle.

The jobs are calling the Compliance API, Anthropic's interface for reading an organization's Claude activity, directory and content. Its limit of 600 requests per minute is shared by all `/v1/compliance/*` endpoints and counted for each parent organization, the top-level container of a Claude Enterprise tenant. Resorts linked under one parent therefore draw on one allowance, so a single throttle should cover all six jobs and every endpoint they call.

A standalone Claude Console organization, meaning one with no parent, gets the 600 for itself. Remote session endpoints also carry a second request budget on top of the shared limit.